**Now that the remote server and Claude Code are preinstalled on our Linux hosts, I assume I can make home directories read-only for Claude Desktop SSH users?**

Keep them writable. Turning on `sshHostProgramsPreinstalled` moves those two programs to `/usr/libexec/claude-desktop-ssh`, but SSH remote sessions still write to the user's home directory. It holds the remote server's socket, token, and log, the files that users upload, and the plugins synced from their devices together with those plugins' programs.

That last item matters if you restrict execution. A `noexec` mount or an application allowlist can block the plugins' programs from running, even though the preinstalled remote server and Claude Code run from the root-owned folder.